# Decision guide: does this round need an analyzer?

Hill-climbing a Claude-powered app against an eval repeats one cycle: analyze, apply, run, record. Two rules hold in every round. Only transcripts from the train split (the cases set aside for reading) are ever opened, and neither the eval set nor the budget changes without going back to the app's owner. Within those rules, the analyze step can take two forms.

**Write the change directly when it is already clear.** That covers two situations: the owner named a specific fix, or the last round's result points straight at one. Skip the analyzer and write `vN/change.md`, the file describing round N's change, yourself.

**Spawn an analyzer when it is not.** Use one fresh subagent through the Claude Code Task tool. It begins with the scores and uses them to choose which train transcripts deserve reading. Its method is open. It might:

- sort cases by the target metric
- diff low scorers against high scorers
- correlate across metrics
- look for cases that stay flat round after round

What comes back is a proposed change and a short rationale that cites the particular traces behind it. That rationale goes into `vN/change.md`, so both routes end with the same file.

**Opening a few transcripts in the main session is not a third option.** The outer session, which runs the loop, reads no transcripts and works from scores alone when choosing changes. The split between the two roles is the data-isolation guarantee. Whatever proposes changes sees train data only, so content from the held-out test set has no path into a proposal. If the scores do not make the next move obvious, the reading goes to the analyzer.